Four partner gateways verify the tokens from a warehouse-robot scheduling vendor's agents. The vendor wants to move to a fresh signing key, with no incident forcing it, and three partners have already confirmed that they hold the new public key.

The fourth sets the schedule. For a planned change of the agent identity signing key on self-hosted Claude Managed Agents, the order is:

1. Publish the new key.
2. Wait until every receiver (each MCP server or gateway that checks the tokens) has it, and only then let your servers sign with it.
3. Keep the old key published until the tokens that it signed expire. The `published_key_files` setting is the one to look at for this.

These rules apply to planned changes only. After a leak, the published key set must right away hold only a new key.